# Memo to the network team: exposing our self-hosted Claude Managed Agents server

**Request.** Our applications outside the Kubernetes cluster need to call the self-hosted Claude Managed Agents server. It listens with plain HTTP on port 8400, and every request from our applications carries the server API key. Please place a load balancer or ingress that terminates TLS in front of the `cma-server` Service, in the namespace `cma-server`, before any outside client connects.

**Required behavior**

| Area | Setting |
| --- | --- |
| Paths and headers | Forwarded unchanged |
| Request body size | Up to 32 MiB accepted, with higher upload limits if we use the Files API |
| Response buffering | Off |
| Response caching | Never |
| Default read timeout | 2 minutes |
| Read timeout for Git requests | 10 minutes, on paths matching `^/cma-[a-z]+/git/` |
| Retries | A `POST` that a server already accepted is never sent again |

**Choosing a target.** Only servers that are ready may receive traffic. If the load balancer sends requests to the `cma-server` Service, the Service takes care of this. If it sends requests straight to the pods, it has to probe `/cma-server/readyz` on each pod and skip any pod that answers `503`.

**Acceptance test.** From a machine outside the cluster, run this with the load balancer's host name:

```bash
curl -s https://<host>/cma-server/healthz
```

The expected response is `{"status":"ok"}`. Note the two similar paths: `/cma-server/healthz` is for this outside check, while `/cma-server/readyz` is the per-pod probe for a load balancer that bypasses the Service.